**Cloning and opening pull requests from the cloud**

To have Claude Code clone a repository on Anthropic-managed infrastructure, or to have a cloud session create a pull request, the repository host matters. Neither operation works with GitLab, Bitbucket, or similar hosts, because both depend on GitHub. The cloning restriction is stated for Anthropic-hosted environments, while self-hosted environments have their own requirements for other git hosts. Teams on a Team or Enterprise plan can also use a self-hosted GitHub Enterprise Server instance with Claude Code cloud sessions.